**Q: I'm new to this. Can Claude answer questions using our company's own documents, or only what it was trained on?**

It can use your material through Retrieval Augmented Generation, usually shortened to RAG. A RAG system retrieves content from a collection that you supply, and Claude draws on that content when it writes its response. The collection can be an internal knowledge base, a codebase or any other corpus of documents.

Enterprises increasingly build RAG applications for several kinds of work: customer support, question answering over internal company documents, financial and legal analysis, and code generation, among others. A question-and-answer tool over your company's documents is therefore one of the common uses of RAG with Claude.